**Inherited a service pinned to `claude-opus-4-6`. The previous owner left a note saying the model is "dead." Do I need to swap it out this week?**

No, the note overstates things. The lifecycle status of Claude Opus 4.6 is Active (legacy), which means it is an older model that remains available, so your service can keep calling it. It came out on February 5, 2026, and Anthropic's commitment is that retirement will happen no sooner than February 5, 2027. Read that date as the earliest possible retirement, not as a scheduled shutdown day. Migration is still worth considering, and the suggested destination is Claude Opus 5.6, the current Opus model.